Product photos and text descriptions both pass through Cowork at an online ceramics shop. The developer rebuilding past listing drafts from saved conversations recovers every description but not one photo.

This is how Compliance API session transcripts (Claude Enterprise organizations only) treat files. Contents get into a transcript only by way of tool calls, and only as text. What happens to the rest depends on where the session ran: a local session, on the user's machine, shows a placeholder for non-text content, while a remote session, in the cloud, omits it. The rebuild code should expect both cases and take the photos from the shop's own storage.

OpenTelemetry logging for Cowork and Claude Code can help locate the originals, since it records file paths. Capturing file contents in that stream is a Claude Code option, with a size cap.